Legacy ZDR, short for legacy zero data retention, changes how a Claude Platform organization attaches a customer-managed encryption key (CMEK) to a workspace. On the Claude Console's Data retention page, select the workspace and then select **Standard data retention**; that makes the **Encryption key** setting appear. Choose your AWS KMS key and click **Save**, then click **Accept** on the data retention terms. As in any organization, the attached key can't be removed or replaced.